**Q: Can I configure which Claude project a repo's Claude Code spend counts toward?**

Yes, for Claude Enterprise spend reporting you can set it in a settings file. Open the project in Claude and copy the ID that follows `/project/` in its URL, stopping at any question mark. Then add this line with your ID:

```json
{ "attributionProject": "PROJECT_ID" }
```

Put it in the repository's `.claude/settings.json`, or in `~/.claude/settings.json` to apply it across repositories. A repository's setting takes effect only after you trust the folder when Claude Code asks.

Make sure the file stays valid JSON, because a stray comma can break Claude Code on that computer.